To find out which existing policies a new rule touches, and where those policies leave gaps, a compliance team needs one particular regulatory change compared with its policy library. Claude Cowork's Regulatory Legal plugin ships a skill for this comparison, and it runs against the library that the plugin has indexed. That skill is invoked as /policy-diff, one of several regulatory-change skills in the plugin.